Graphite Reviewer, Graphite's Claude-powered code reviewer, drew praise from three customers quoted in Anthropic's Graphite case study. Nik Koblov, Head of Engineering at Ramp, said its automatic comments catch subtle errors before they become bugs. Ben Kraft of Notion called it "impressively high-signal" and said it had already caught several real bugs before they reached customers. Brian Michel of The Browser Company said it balances showing problems with not being annoying and lets him iterate faster.